One way of building on Claude Platform takes the thinking decision out of the developer's hands. Claude's reasoning stays on at all times, the product chooses the thinking configuration, and the agent's definition offers no `thinking` field to fill in. That product is Managed Agents. It differs from the Messages API, where a request can carry `thinking` and a few models allow it to be turned off. To get more or less reasoning from a managed agent, adjust effort on its model.